**Why every session says "User"**

*I opened a few sessions in our Claude Enterprise smart report and each one is just labeled "User," with no session ID anywhere. Did the names fail to load?*

Nothing failed. Whether smart report viewers can ever see who ran a session is governed by an optional toggle, "Allow attribution to individual users," found in the Analytics section of Organization settings > Capabilities. It's off by default. As long as it stays off, every drilldown, meaning the session detail you reach by clicking into a chart, puts "User" where a name would be and hides session IDs. An Owner or Primary Owner can turn it on. Even then, drilldowns start with "User" until a viewer reveals names, and that action is logged.